**A customer tries to link from a second user profile**

A customer's Claude organization is linked to your app through one user profile, and an approval starts for the same organization under another profile. Claude Platform OAuth, a beta service, answers on the redirect with an error. The reverse case, a profile already linked to your app through another organization, gets the same answer. So does a code exchange at the token endpoint when either one was linked another way in the gap since approval. In all three situations the error is `user_profile_already_linked`.